The Evernote MCP server, which connects an Evernote account to AI tools, offers two kinds of search according to its Claude marketplace listing. Keyword search uses Evernote's search grammar to filter notes by notebook, tag and date. Semantic search works by meaning instead: it surfaces notes by what they are about, even when the user can't remember the words they used. The listing heads this feature "Search by keyword or by meaning."